**I budget context by counting tokens up front. Which async-specific extras show up in the number?**

Token counting supports async tools on the Claude Messages API, the feature for answering a slow call with `status: "running"` and sending its result later. A count follows the same rules as a Messages request and includes three things that come from the feature:

1. The wait tool, which you declare in `tools` so that Claude can wait for results.
2. The short text that the API adds to running results and late results.
3. Any call that Claude still receives after a compaction summary.

You don't write the added text, so an estimate built only from your own content would miss it. The count already covers it.